# Context, delegation and measurement in AI Fluency for Scientists

The Claude Academy course AI Fluency for Scientists (beta) pairs each of three problems in working with AI with something the learner builds.

The first problem is generic output. According to the course, AIs tend to give generic answers unless they have context about a person's work. Learners are therefore shown what an AI needs to know to be helpful, which includes their research, methods and goals, and how to make that context persist from one session to the next. The matching build is a workspace where Claude already knows the learner's research, so the learner stops explaining it.

The second problem is the limit of chat. In a chat the user directs every step, which means the AI saves time only while the user is present. Working agentically, in the course's sense, means handing over a whole workflow and knowing whether the result can be trusted. Learners finish this part with a tested skill that does part of their work the way they would, and with an agent that finds new papers in their field and reports every week.

The third problem is judging new models. They come out often, and their public scores say little about an individual scientist's work. In response, each learner builds a five-task benchmark, a repeatable way to measure whether AI is getting better at the tasks they care about. When a new model appears, the benchmark shows in minutes whether it is better at the learner's work.